Get Tunnel Certificate, the deprecated Claude Admin API endpoint that retrieves one MCP tunnel certificate, can be called from curl with the tunnel ID, certificate ID and API key supplied as shell variables:

```bash
curl https://api.anthropic.com/v1/organizations/tunnels/$TUNNEL_ID/certificates/$CERTIFICATE_ID \
    -H 'anthropic-version: 2026-10-21' \
    -H 'anthropic-beta: mcp-tunnels-2026-05-19' \
    -H "Authorization: Bearer $ANTHROPIC_API_KEY"
```

Existing integrations can make this request during the migration window, after which the endpoint will be removed. New integrations should use `/v1/tunnels` on the Claude API.